A QA tester at a game studio is checking an internal tool that displays decisions on Claude budget raises. She has seen tools crash on empty values before, so she wants to know which pieces of the response may be empty and deserve a test case.

In the Claude API's `IncreaseRequestApproveResponse` object, which describes a spend limit increase request, five fields can be `null`:

```
resolution: SpendLimitIncreaseRequestResolution or null
resolved_at: string or null
resolved_by: SpendLimitIncreaseRequestResolvedBy or null
spend_limit: SpendLimit or null
spend_summary: SpendSummary or null
```

`resolution` says how the request was resolved, and it is `null` while the request is pending. `resolved_at` is a date-time string when it has a value. Her test plan should include a `null` case for each of the five fields, so the tool checks them before reading anything inside.